**Q: The note just says "asthma" with nothing about severity. I believe the unspecified code is actually the right answer here, not a cop-out. Correct?**

Correct, under Anthropic's icd10-cm-skill (Claude for Healthcare plugin). When a note doesn't subtype a condition, the skill treats the unspecified ICD-10-CM code (.9, .50, .909) as the correct one and says it "is not a fallback or a failure."

Its examples:

- Asthma with no severity is J45.909.
- Psoriatic arthritis with no subtype is L40.50.
- Type 2 diabetes with no complication linked in the note is E11.9.
- Hepatitis C without documented chronicity is B19.20.

So a note reading only "asthma" gets J45.909.